`zoom-rest-api` and `zoom-meeting-sdk` are the two skills that the partner-built Zoom plugin for Claude lists, in that order, for its meeting-links-versus-embedding use case. The first, `zoom-rest-api`, serves to create meetings and understand what `join_url`, the Zoom meeting link, is. The second, `zoom-meeting-sdk`, serves to embed meetings correctly. The ordered list appears under "Skills Needed" in the guide "Meeting Links vs Embedding (REST `join_url` vs Meeting SDK)".